**Tool runner and basic manual loop: no async tool support**

The SDK tool runner, which automates tool execution for the Claude Messages API, does not support async tools. The basic manual tool loop shares that limit. That loop runs tools while `stop_reason` is `tool_use` and exits at the first response with any other value. With async tools, a tool call can still be running at that point. Applications that use async tools therefore need a loop built specifically for them.